**If I add my repo to Claude through the GitHub integration, it pulls in my pull requests and commit log too, right?**

It doesn't. The GitHub integration, which lets you add repository content to Claude chats and projects, syncs files and nothing more: their names and their contents, taken from a specific branch of the repository. Commit history stays behind, as do pull requests (PRs) and other metadata. As an example, if you select a source folder in the file browser, Claude receives the files in it as they exist on that branch, without the commits or PRs that produced them.